A recruiter who codes a little wants several versions of each job posting. She already has a step that decides on the styles, but she keeps hand-writing a new instruction for every style and trimming unwanted lines from around the finished text.

One reusable template covers both problems. In the Claude Cookbook's orchestrator-workers recipe for Python, workers are the LLM calls that each carry out one subtask planned by an orchestrator LLM, and they all share this prompt:

```python
WORKER_PROMPT = """
Generate content based on:
Task: {original_task}
Style: {task_type}
Guidelines: {task_description}
Return your response in this format:
<response>
Your content here, maintaining the specified style and fully addressing requirements.
</response>
"""
```

`{original_task}` supplies the overall request, `{task_type}` names the style, and `{task_description}` carries the guidelines for that style, so each worker has full context. She passes the template as `worker_prompt` to `FlexibleOrchestrator`, which fills the placeholders and keeps only what appears inside the `<response>` tags.